Two data-handling programs, zero data retention (ZDR) and HIPAA, both come back "Not eligible" for one beta Claude feature, yet the two entries differ in reach. On the ZDR side there is a single carve-out, which goes to self-hosted Managed Agents under Legacy ZDR. On the HIPAA side the status extends across all Managed Agents sub-features. These entries describe the cloud sandboxes of Claude Managed Agents, meaning the isolated containers that sessions receive from a cloud environment.